**An `allUsers` binding on the gateway's Cloud Run service: where it comes from**

Someone who deployed Claude apps gateway by hand with `gcloud run deploy` and `--no-invoker-iam-check` has no `allUsers` binding to manage. A deployment that does show `allUsers` holding `run.invoker` is consistent with the default of the Google Cloud reference assets, the example scripts and Terraform in `examples/gateway/gcp` of `anthropics/claude-code`, which use that grant in place of the flag. Ingress and load balancing don't vary between the two routes: each uses `internal` ingress, and neither provisions a load balancer for you.